Inside a tool loop, Claude Sonnet 5.5 may not act on a `role: "system"` message appended to the conversation. That matters for a harness that changes models mid-loop and normally delivers per-model instructions that way to keep thinking blocks valid on the Claude API. For such routes, write out the instructions for every model, label which model each set is for, and place them together in the top-level `system` prompt that the models share.